**I've exported decks from plenty of tools, so I expect everything in my Claude Slides deck, charts included, to be editable once I download it as PowerPoint. Correct?**

Only partly. After you download a Claude Slides deck as PowerPoint, you can keep editing text boxes, tables, pictures, slide backgrounds and speaker notes. Charts, icons and shapes become pictures, so make your changes to those in Claude before you download.

Two things don't come along at all. Slide transitions are left out, and so are skipped slides, meaning any slide you marked with Skip slide to omit it without deleting it. If you need the transitions, the Web page (.html) download keeps them.